In the Claude Enterprise Analytics API, `actor.email` and `summaries` were both retired by Claude API version `2026-10-21`. Each has a direct successor:

* Per-user usage report and per-user cost report: `actor.email_address` replaced `actor.email`.
* Activity summaries response: `data` replaced `summaries`.

Requests made with `anthropic-version: 2026-10-21` receive responses without the old names, so parsing code has to use the new ones.